One hour is how long a Zoom access token lasts, so a WebSocket client should replace its token before it runs out. That lifetime and that advice come from `connection.md`, the WebSocket guide in the Zoom plugin of anthropics/knowledge-work-plugins. Zoom's OAuth response reports the lifetime in `expires_in`, usually 3600 seconds, alongside the `access_token`. The guide's `getAccessToken` function returns the two as `expiresIn` and `accessToken`, from which an expiry time in milliseconds is derived, with `now` set from `Date.now()`:

```javascript
this.accessToken = accessToken;
this.tokenExpiry = now + (expiresIn * 1000);
```